The heading above Anthropic's platform features eligibility table mentions both the Messages API and Claude Managed Agents, so a developer building a wedding-venue booking agent copies every rating into her plan for both. Her company has legacy zero data retention (Legacy ZDR).

That copy is wrong for half the plan. The table lists features that relate to both products, some of them available in only one, but each rating describes eligibility in the Messages API. Effort, for example, is rated "Yes" for ZDR at `/v1/messages` with `effort`, and data residency is rated "Yes" at `/v1/messages` with `inference_geo`. Neither rating carries over to Managed Agents.

For Managed Agents she should read the Claude Managed Agents row under Managed Agents features. No feature there is eligible for Legacy ZDR or HIPAA readiness, apart from self-hosted Managed Agents under Legacy ZDR.